A wedding planning assistant keeps one conversation per couple for a year, covering venues, caterers and guest lists. Its developer trims the history with a home-made script that drops the oldest turns, and Claude loses the early budget decisions along with them. The app calls Claude through the Converse API on Amazon Bedrock's `bedrock-runtime` endpoint.

Compaction on demand lets the app ask for a summary instead. On `bedrock-runtime` it is in beta, runs only on supported models, and needs the InvokeModel API; Converse won't do, so those calls have to move. A request that asks for a summary gets back a response holding one `compaction` content block. The beta is named `compact-2026-09-04`, and sending it once is not enough. Every later request that includes the `compaction` block must send `compact-2026-09-04` too, the same way as the summary request.